**Q: We're a small IT team and don't want to maintain MDM profiles or host a config server. Can we still manage Claude Desktop's third-party setup centrally, and can I just sign up for that myself?**

The Enterprise Admin Console fits that situation. It is an Anthropic-hosted console, edited in a browser, for managing Claude Desktop on third-party (3P), which is the standard app plus a managed configuration that activates third-party inference mode. It lets you manage that configuration centrally without operating MDM profiles or a server. One condition applies: your users must be able to sign in to Claude Desktop with a Claude account tied to their work email. As for signing up, contact your Anthropic representative to have an organization provisioned.